`wix-stores-bookings-cross-sell` is a skill in the Claude marketplace plugin WiX Stores Sales & CRO - Automations.app. It designs an opt-in cross-sell, and it is intended for a business that uses both Wix Stores and Wix Bookings. In building the design, the skill maps real order events and real booking events. Two things are excluded: cancelled bookings and duplicate sends.